**Which cost fix to try first for a tool-heavy agent**

Eight questions cost $0.0154 in input instead of $0.0554 once an agent's 14 tool definitions, 3,305 tokens in all, were cached. That result came from a Claude Academy demo recorded in September 2026 on claude-sonnet-5, and results may differ on newer models. The change was one Python line:

```python
TOOLS[-1]["cache_control"] = {"type": "ephemeral"}
```

Because it is so small, this step, prompt caching, is the place to start on the Claude API. Afterwards, compare billed input tokens for typical traffic with `allowed_callers` set on your tools and without it, which tests whether programmatic tool calling (a Claude-written script calling the tools) pays off.